The bot scopes requested by the Claude Slack app, installed for Claude Tag, cover reading and posting in channels the app is a member of, reactions, files, canvases, user lookup and public-channel search. The set of scopes can change between releases. For that reason, Slack's install consent screen, which shows the full current list, is the canonical reference for what the app asks for.